A research tool for investment analysts holds two collections, earnings reports and commercial contracts, and feeds matching passages to Claude to answer questions. The developer wants lookup tuned to the language of each field and plans to split both collections into 30,000-token pieces.

Anthropic offers no embedding model, and Voyage AI by MongoDB, the provider its guide covers, has two domain-specific ones, both listed under its previous generation. `voyage-finance-2` is optimized for finance retrieval and RAG (retrieval-augmented generation, which supplies retrieved text to a language model) and has a context length of 32,000 tokens. `voyage-law-2` is optimized for legal retrieval and RAG, with a shorter context length of 16,000 tokens.

His 30,000-token pieces fit the finance model but exceed the legal model's limit, so contracts need pieces of 16,000 tokens or fewer. Both models offer only 1024-dimension vectors, and both are text models called with `embed()` in the `voyageai` Python package.